Dana runs an investment club's records and wants rows from a fund's trade email, which arrives as an image. One fund has several trades, and her first attempt at a flat list of fields had no place to group them.

The Claude Cookbook "Multi-modal" notebook (March 8, 2024) solves this shape with two nested Pydantic `BaseModel` classes, which define the typed structure that LlamaIndex's `MultiModalLLMCompletionProgram` fills using `AnthropicMultiModal`:

```python
from pydantic import BaseModel

class TickerInfo(BaseModel):
    """List of ticker info."""
    direction: str
    ticker: str
    company: str
    shares_traded: int
    percent_of_total_etf: float

class TickerList(BaseModel):
    """List of stock tickers."""
    fund: str
    tickers: list[TickerInfo]
```

`TickerInfo` describes one trade, with an integer share count and a float percentage. `TickerList` holds the fund name and a list of those trades. Dana passes the outer class, `TickerList`, as the program's `output_cls`.